A bootcamp instructor, Renée, wrote class notes telling students to change how Claude Code presents its answers with a dedicated slash command, switching back and forth in the middle of an exercise. A student points out that the command is now marked as deprecated.

Her notes predate Claude Code 2.1.73, released on March 11, 2026. That version deprecated the `/output-style` command and directed users to `/config` instead. It also fixed the output style at session start, a change made for better prompt caching. Renée should update her notes in two ways. Students choose the output style through the configuration menu:

```
/config
```

Because the style is fixed when a session starts, the exercise should have students settle on a style before beginning the session they work in.